**`async_tools` in Claude Managed Agents (beta)**

`async_tools` is the session setting that turns on async tools in Claude Managed Agents, a beta launched on December 9, 2026. With async tools, the agent can keep working and respond to your messages while its tool calls run. Set it when you create a session:

```json
{"async_tools": {"type": "enabled"}}
```

The snippet shows only that setting. Turning it on changes how your client answers tool calls, so review that part of your client first.